Investigating, prioritizing and remediating vulnerabilities across their full lifecycle is enterprise security work that one startup automates with AI agents. Claude serves as the reasoning layer behind those agents. The startup is Cogent, which Anthropic's Founder's Playbook describes as an applied AI lab building agents to automate critical enterprise security tasks.